**Q: New to Claude Cowork. To turn a webinar into posts, do I need to hook up HubSpot, Google Drive, and Notion? What does each one do?**

Add a connector for each tool you want Claude to use. You control permissions and access. For webinar repurposing, the three play different roles:

- **HubSpot** lets Claude read your published blog posts, so the new draft matches your live voice and structure.
- **Google Drive** is optional. With it, Claude can write the long-form drafts to Docs for review and pull brand assets from Drive.
- **Notion** is also optional. Claude reads your content calendar there so its angles don't duplicate what's already scheduled.

Start with HubSpot, and add the other two if you want those extras.